**What happens in the `anthropic` Ruby gem when the API returns an enum value or block type my installed version has never heard of?**

The SDK's converters, which turn response data into model objects, never raise on it. An unknown enum member comes through as the raw String. An unknown `type` inside a union of models is coerced, best-effort, into the nearest known variant class; that object's `#type` is then the raw String, and its unknown fields stay reachable through `#to_h`. Only values that match nothing at all remain Hashes. As a result, matching on a class can hand you data the SDK doesn't recognize, so code that cares about the difference checks `type` or the generated constants.